**A colleague said the Claude Console has a guided flow for Kubernetes. If I prototype there and move to the Admin API afterwards, will I need different settings?**

The settings carry over. The federation issuer and federation rule take the same values whether you type them into the wizard or send them to the Admin API.

To find the flow, open the Workload identity page in the Claude Console at `platform.claude.com/keys/workload-identity`, click **Connect workload**, and pick the **Kubernetes** tile. The wizard sets up Workload Identity Federation by creating three resources for you: it registers the federation issuer (your cluster), creates an Anthropic service account, and creates the federation rule that links the pod's token to that account.